A conference organizer needs a new loop of sponsor slides built, assigned to the breakout rooms, reshuffled at midday and removed when the event ends. Her developer asks how many permissions that takes on the playlist side. The granular OAuth scopes reference in the Zoom plugin for Claude (anthropics/knowledge-work-plugins) lists a single scope for changing Zoom Rooms Digital Signage library playlists, given with two endings:

```
zoom_rooms:write:digital_signage_library_playlists:admin
zoom_rooms:write:digital_signage_library_playlists:master
```

According to that reference, the scope is paired with five endpoints: adding a playlist, updating a playlist, deleting a playlist, updating a playlist's content items and updating a playlist's published rooms. Creating the loop is the add call, assigning rooms is the published-rooms update, the midday reshuffle is the content-items update, and the final removal is the delete, which also uses `write`.